**Optional user context in the S&P Global tear-sheet skill**

The S&P Global tear-sheet skill (anthropics/financial-services) tells Claude to listen for context that the user provides naturally. If the user mentions who the acquirer is, what they sell, or who the likely buyers are, Claude is to work that into the relevant synthesis sections: Strategic Fit, Conversation Starters and Deal Angle. The skill adds a limit: "Don't prompt for this information — just use it if offered."